**Where in the response is the ID of the chart Claude just built? I ran a data analysis with code execution and want the result on my disk.**

Look at the `bash_code_execution_tool_result` content block in the Messages response that created the file. The generated file's `file_id` appears there, whether the file came from the code execution tool or from a skill. Pass that ID to the Files API download call. In the Python SDK, that takes two lines:

```python
file_content = client.files.download(file_id)

file_content.write_to_file("downloaded_file.txt")
```

Change the path in `write_to_file` to whatever name suits your output. Without an SDK, the equivalent HTTP request is `GET /v1/files/{file_id}/content`. This works only for generated files, since downloading a file that you uploaded yourself returns a 400 error.